**Which kind of key do I need to read plugin shares? We have a few different admin and compliance keys floating around.**

List Plugin Shares (`GET /v1/organizations/plugins/{plugin_id}/shares`) in the Claude Plugins API takes either of two credential types:

- An Admin API key that has the `read:plugins` scope or the `read:org_audit` scope.
- A Compliance Access Key that has the `read:compliance_org_data` scope.

The second option carries a condition: `read:compliance_org_data` is accepted only while the Compliance API is enabled. If it is not enabled, use an Admin API key with one of the two admin scopes. Whichever key you choose, the organization must be a Claude Enterprise organization without HIPAA readiness enabled, because the Plugins API is not offered elsewhere.